**A setup scattered across a dozen files**

Marisa maintains a small web agency's repositories. Over a year she has collected review instructions, a helper definition for delegated tasks, a script that should run after edits, and a connection to an internal tool server. Each new laptop means copying them one at a time, and she always forgets one.

What she is missing is a Claude Code plugin. A plugin is a directory that holds skills, agents, hooks, MCP servers, or other components, and Claude Code treats that directory as a single unit, both when installing it and when loading it. Her review instructions map to a skill, the helper to an agent, the after-edit script to a hook, and the tool connection to an MCP server. With all four in one plugin directory, she installs one thing, and the pieces load together.